A beekeeping journal app on Claude Opus 5.5 has piled up a season of hive discussions, and its developer wants to send less of the model's old reasoning. Which pieces can go?

Claude Opus 5.5 has preserved thinking: each `thinking` block's `signature` records the conversation that produced it, and the Claude API verifies that record on replay. The check accepts a removal only if the remaining blocks form one contiguous window of the originals. With blocks T1 to T6, the app may send T3–T6 (oldest run dropped), T1–T4 (newest run dropped) or T3–T4 (both), but not T1, T2, T5, T6.

Two counting rules apply. Adjacent thinking blocks inside one turn count as a single block. When the history contains a compaction block, a trim from the front starts with the oldest thinking after that block. Removed blocks must stay out of later requests.